**Can I batch several tool results from Managed Agents workflow threads into one send? `events` takes a list, after all.**

Send one result per request. In Claude Managed Agents (beta), the server refuses the entire request if it refuses any event inside it. Threads of a workflow run, the background execution of a multi-agent program, get archived by the server, and a result for an archived thread can return 400. In a batch, that one late result would take the valid ones down with it.

In Python, where `results` holds pairs of a call event's `id` and its output text:

```python
for call_id, text in results:
    try:
        client.beta.sessions.events.send(
            session_id,
            events=[
                {
                    "type": "user.custom_tool_result",
                    "custom_tool_use_id": call_id,
                    "content": [{"type": "text", "text": text}],
                },
            ],
        )
    except anthropic.BadRequestError as error:
        print(error.message)
```